**Organization settings > Tunnels: where setup tokens begin and end**

**Organization settings > Tunnels** in claude.ai leads to the page of each Claude Enterprise MCP tunnel. An Owner (Owner or Primary Owner) opens the tunnel's page there and creates a setup token under **Setup tokens**. The same role closes the loop: when setup passes, an Owner revokes each setup token obtained for that install, skipping those already revoked. On Helm, any `tunnel-setup` Secret is deleted as well. For a research preview tunnel, this procedure applies only on release 3.0.0 or later.